**After I create a new version of my custom skill through the Anthropic Python SDK, I'd like to log which version it was and when it happened. Where do I get that?**

Both values are on the object that `client.skills.versions.create` returns. Read `version.id` for the ID of the new skill version, and `version.created_at` for the time at which that version was created.

```python
from anthropic.lib import files_from_dir

version = client.skills.versions.create(
    skill_id=skill_id,
    files=files_from_dir(skill_path),
)
print(f"Version ID: {version.id}")
print(f"Created: {version.created_at}")
```

In this snippet `client` is an `Anthropic` client, `skill_id` is the existing custom skill and `skill_path` is its local directory. Keep the two IDs apart in your logs: `version.id` names this particular version, while `skill_id` names the skill itself.